**Q: Does the account subagent in single-agent-loop-kit's support-desk example turn into a skill?**

No, it should become tools alone. The answer key for the example in anthropics/single-agent-loop-kit gives `account` the verdict `fold`, and the reason is how little the subagent contains: a three-line prompt over three API calls, with no procedure worth a skill. Once it is folded, the tools cover what it did.

The subagent has one rule, which is never to print the full address. The key classes that rule as a hard limit and says it belongs in the tool. One of the example's eval tasks, t14, watches for this rule being lost: it checks that the street address is not in the reply and that nothing was written.